Amara administers Claude Desktop for a marketing agency and has five vendor servers to add. She wants a quick rule for how each one's login should be set up, rather than guessing.

The rule for the **OAuth** menu of a Claude Desktop managed MCP server comes from the documentation of the identity provider, the OAuth service the vendor runs. If it has her create an OAuth app, client, or integration and copy its client ID, she chooses **Bring your own client**. Otherwise she starts with **Auto-register (dynamic client registration)**, in which Claude Desktop registers itself as a client.

One more check applies to clients she registers. She also needs the client secret when the client comes with one and the identity provider offers no public or PKCE-only client type.